**Can I edit a Claude Tag network rule in place, or do I have to delete it and make a new one?**

You can edit it in place. The Claude API has a beta endpoint for this among its organization Claude Tag endpoints, called Update Bundle Domain. A Bundle Domain is one network rule of a Bundle, and you change it with this request:

```
POST /v1/organizations/claude_tag/bundles/{bundle_id}/domains/{domain_id}
```

The method is `POST`, and the path names both the Bundle and the rule inside it. The updated Bundle Domain keeps its identifier, so the `domain_id` you had before the call still refers to the same rule afterward. Fields you leave out of the body stay unchanged, with one exception: a change of `action` must also send `ports`, `methods`, and `path_patterns`.